**The seven platforms for Claude structured outputs**

Claude structured outputs, which hold responses to a schema supplied by the developer, are offered through the Messages API on seven platforms:

* Claude API
* Amazon Bedrock
* Amazon Bedrock (bedrock-runtime)
* Claude Platform on AWS
* Claude Models on Google Cloud (Anthropic managed)
* Claude Models on Google Cloud (Google managed)
* Microsoft Foundry

The feature has stable status on each of them.